A property management platform asks Claude to prepare a monthly summary per building: fetch the tenants, then each tenant's payments, then the open repair tickets. Claude calls one tool, reads the result, calls the next, and the long chain makes the report slow to arrive.

Programmatic tool calling (PTC) on the Claude API changes the shape of this work. Instead of making a round trip through Claude for every call, Claude composes multiple tool calls into one script. In the code that Claude writes, tools are invoked as functions, so fetching payments for each tenant becomes a function call inside a loop. The script runs in the code execution container, the Anthropic-hosted sandbox. This avoids the latency and tokens that each separate round trip would add under standard tool use.